The local config file and the managed location are two separate places where a configuration for Claude Desktop on third-party (3P) can be written. Mixing them up is a common cause to check when the app shows the standard claude.ai sign-in screen instead of the home screen. The configuration may have been written to the local config file while the administrator is checking the managed location, or it may be the other way around.